While checking the Kubernetes cluster that serves a manufacturer's maintenance-records MCP server, an on-call engineer finds the words `at capacity` in a log. He needs to decide whether this is a live problem.

In the tunnel client log of a Claude Enterprise MCP tunnel, an `at capacity` line normally leads to the troubleshooting case "The tunnel is at capacity." The exception is an older line from a Helm pod that shows `2/2` under `READY`, so he checks the pods of the install named `mcp-tunnel`:

```bash
kubectl -n mcp-tunnel get pods -l app.kubernetes.io/component=gateway
```

If the line is older and its pod shows `2/2`, the capacity case doesn't apply. A pod that stays below `2/2` has its own case, "A rollout doesn't finish." Research preview tunnels in claude.ai need release 3.0.0 or later for this check.